# Claude Managed Agents: three resources, one workshop build and one customer example

Claude Managed Agents is an Anthropic platform for building and shipping agents. It has three core resources, called agent, environment and session. Anthropic's webinar "How to ship and scale agents with Claude Managed Agents" states its learning goal in terms of them: how to build and ship a production-grade agent using those three resources.

The webinar approaches the platform from two directions. The first is a build that participants carry out themselves. They define each of the three resources (an Agent, an Environment and a Session), then stream events and connect custom tools. Six functions hold the whole build. According to Anthropic, a participant comes away with a running agent, a mental model of the server-side loop, and a roadmap to production features.

The second direction is an example from a company that has used the platform. Notion built External Agents with Managed Agents. External Agents pair two things: Claude's strengths in coding and file editing, and Notion as the place where teams collaborate. Eric Liu, a Product Manager at Notion, demos how Notion did this, and his demo comes after the build. Participants therefore see Notion's work once they have already defined an agent, an environment and a session on their own.